Claude is Anthropic's AI assistant for life and work. Anthropic designed it as a thinking partner rather than a simple chatbot, meaning that it helps people tackle complex problems and work through challenging situations instead of only answering simple questions. Its range covers conversational and text processing tasks, among them summarization, search, creative and collaborative writing, Q&A and coding. Claude can automate work and can also augment the work that a person does.